**Decision guide: which iOS scenario matches a help-giving app?**

A team planning an iOS app on the Zoom Video SDK can check its idea against the iOS High-Level Scenarios page in the `video-sdk` skill of the Zoom plugin. That plugin is a partner-built Claude plugin, kept in Anthropic's `knowledge-work-plugins` GitHub repository, for planning, building and debugging Zoom integrations. The page covers five use cases: concierge mobile sessions, premium creator rooms, mobile field diagnostics, iOS-first support escalation and training cohorts. Two of them, field diagnostics and support escalation, are told apart below by how the video comes into use.

**Does the interaction begin as text support and then move to video?** The match is iOS-first support escalation. The plugin describes it as a transition from text support to live video in-app, so the change of medium happens inside the same application. Its second point is to "Persist case context while session state changes." The information about the support case has to survive as the session moves from one state to another.

**Does an expert need to see what the device's camera sees?** The match is mobile field diagnostics. In this scenario, real-time camera streams go to an expert reviewer. Tagging key media events with metadata is listed too, and the plugin labels it optional.

**Does neither question apply?** The other three names on the page remain as candidates. Consultations point to concierge mobile sessions, rooms with hosts and an audience point to premium creator rooms, and classes point to training cohorts.